Owen keeps a checklist panel open all day in Claude Code, drawn by a mod he wrote (a mod is an add-on that can draw in a session). Since he added the panel, the short pop-up notices from his lint mod have stopped showing in the terminal, though the debug log confirms that each `$.ui.toast` call ran.

A pane can hold toasts, which are those pop-up notices. If a mod passed `holdToasts` when it opened the pane that's showing, toasts don't appear. The pane can belong to the mod raising the toast or to a different mod.

Closing the pane ends the hold. Owen's pane is his own and is meant to stay open, so he removes `holdToasts` from its `$.ui.open` call and opens the pane again. With another author's pane, he would close it.